`OnRoomsCreated(IBOCreator* creator, IBOData* data, IBOAdmin* admin)` handles the last two host-side steps in the Zoom plugin's breakout room workflow example for the Zoom Windows Meeting SDK. It preassigns users with the helper `PreassignUser`, which takes the Creator interface, the Data interface, a user name and a room name. It then starts the rooms with `StartBreakoutRooms(admin)`, which takes the Admin interface.

```cpp
void OnRoomsCreated(IBOCreator* creator, IBOData* data, IBOAdmin* admin) {
    // Step 4: Assign users
    PreassignUser(creator, data, L"John", L"Team Alpha");
    PreassignUser(creator, data, L"Jane", L"Team Beta");
    
    // Step 5: Start rooms
    StartBreakoutRooms(admin);
}
```